**Q: I'm new to this. What risks does the `/demand-draft` warning say come with actually sending a demand letter?**

The warning is the send-gate note, a reviewer-facing paragraph that the `/demand-draft` skill in Anthropic's litigation-legal plugin attaches to each in-chat draft. It names three possible effects of sending. First, the letter may constitute an attorney communication. Second, it may create implications under FRE 408 or a state equivalent, which the skill ties to whether the letter counts as a settlement communication. Third, it may start the clock on disputes, counterclaims and statutes. The note says sending "may" do these things, not that it always does, and it requires a licensed attorney to review the draft and take professional responsibility first.